# Code review: blocking a path in a Claude Tag Bundle

A teammate proposes this JSON body for `POST /domains` on a Bundle in the Claude Tag API (beta, Claude Enterprise organizations only). A domain entry allows or blocks the requests that its `match` selects, and the goal here is to stop requests under `/docs/` on one service.

```json
{
  "match": {
    "hosts": ["example.com"],
    "path_patterns": ["/docs"]
  },
  "action": {"type": "block"}
}
```

**The pattern is wider than intended.** Items in `path_patterns` are RE2 regular expressions, and they may match at any position in the path. The unanchored `/docs` catches `/docs`, but also `/docs-old` and `/private/docs/plan`. Writing `^/docs/` pins the match to the start and selects paths under `/docs/`, though it leaves `/docs` itself unmatched.

**Query strings are out of reach.** The expression is tested against the decoded path with the query string removed, so a later pattern aimed at a query parameter would have nothing to compare against.

**A partial block is the weaker design.** The service might expose the same action through a different path or method, so blocking one path is less dependable than blocking the host. There is a side effect too: Agent Proxy, which applies domain entries, decrypts requests to the rest of the host. As with an allow entry, that decryption breaks client certificates and certificate pinning, so some tools can fail.

If nobody needs `example.com`, the reviewer's preferred version omits the pattern. A block entry defaults to every port, every method and every path:

```json
{
  "match": {"hosts": ["example.com"]},
  "action": {"type": "block"}
}
```

In an Anthropic-hosted environment, this entry refuses a matching request even if an allow entry or credential at the same precedence level also matches it.